**Where executables go, and which paths collide**

Executables in a plugin must live somewhere other than a top-level `bin/` folder, because any file there causes a refusal when uploading to a Claude Enterprise organization. Near-identical paths are refused too: `read.md` cannot accompany `Read.md`, and the same goes for paths separated only by Unicode normalization or by trailing dots and spaces. Non-relative paths, `..`, and characters beyond letters, digits, spaces and `_ . - / ( ) ,` are also disallowed. The Plugins API enforces this on plugin and version uploads.